**Q: How do I make sure a group sees only its own plugin marketplaces, even when its members belong to other groups too?**

In the Enterprise Admin Console for Claude Desktop 3P, one policy makes this decision for each user: the highest-ranked of their permission policies that sets **Plugin marketplaces**. It determines whether the user also gets marketplaces from other policies and from the organization-wide list. If the **Also include the organization’s marketplaces** checkbox is cleared in that policy, the user gets only the marketplaces listed in it. So clear the checkbox in the group's policy, and drag the policy above any other that sets **Plugin marketplaces** for the same people. If the list is empty when you clear the checkbox, the console copies in the organization-wide marketplaces, and you remove the unwanted ones.